Before a Windows app built on the Zoom Meeting SDK can use AI-generated summaries or AI questions and answers in a meeting, three conditions must hold. The meeting has to be under way, which corresponds to the status `MEETING_STATUS_INMEETING`. Starting a feature calls for host privileges. The feature must also be turned on in Zoom account settings. The Zoom plugin's example in Anthropic's knowledge-work-plugins repository gives these three items as the prerequisites for Zoom AI Companion features.